The same script that lists alert receivers for one client's public-library catalog assistant returns `404` when a freelancer runs it for a second client. The Python SDK sends the beta header, and the credential is an Admin API key.

What remains is the organization, or the ID. Organization webhooks (beta, Claude API) return `404` when Anthropic hasn't turned them on for the organization, when the organization has HIPAA readiness enabled, or when a `webhook_endpoint_id` matches no endpoint in that organization.

For access, the first case that fits applies. An organization with HIPAA readiness can't use the feature. One that can use customer-managed encryption keys has it. Any other organization, including one with only customer-owned storage, contacts its Anthropic account team to request access. For a request that names an ID, the freelancer should confirm the ID came from this client's organization.